A systems administrator at a logistics firm wants a nightly script that pulls how often each plugin was installed and used. Until now she has been asking team leads by email. The Claude API has an organization analytics endpoint for this, Get Plugin Usage, which reports per-plugin install and invocation usage across Claude Code, Cowork, and Chat and Cowork unified (Cowork's features inside claude.ai chat). She calls it with a plain GET request:

```bash
curl https://api.anthropic.com/v1/organizations/analytics/plugins \
    -H 'anthropic-version: 2026-10-21' \
    -H "Authorization: Bearer $ANTHROPIC_API_KEY"
```

The API key travels as a bearer token in the `Authorization` header, and it must carry the `read:analytics` scope. The `anthropic-version` header, set here to `2026-10-21`, is optional. Before scheduling the job, she checks that the key stored in `ANTHROPIC_API_KEY` has that scope.